When two people share a computer, the second one inherits approvals that the first gave Claude in Outlook, even after a sign-out and even under another Claude account or Microsoft 365 account. The carry-over covers "Always allow" choices on approval cards, the chosen permission mode (for example "Ask before edits"), and the "Always allow mailbox search" switch. The cause is where Claude for Outlook keeps these settings: they are saved on the device, and the account plays no part in them.